A customer-support chatbot vendor is moving a long-time client, a furniture retailer, onto its setup where retained prompts and responses go to the vendor's own bucket. The onboarding script always creates a new record for the client, but this retailer was registered months ago.

The script needs a branch for that case. With Enterprise Frontier Safeguards (EFS), in beta on Claude Models on Google Cloud (Google managed), each end customer has its own user profile, whose ID starts with `uprof_` and goes on every request made for them. When the end customer already has a profile, the vendor marks that existing profile as eligible instead of creating one. Creation is the path for new end customers. Before sending requests, the vendor retrieves the profile and checks that `programs.efs.status` is `active`.